On Monday morning, a travel booking company's sync script reports that a credential has vanished: the ID it saved now returns `404`. The developer is about to add the credential again. On Friday, a colleague had replaced its secret in claude.ai.

The credential belongs to a Claude Tag Bundle, the resource that holds repositories, plugins, credentials and domain entries in the Claude Tag API (beta, for Claude Enterprise organizations only). Whenever a person replaces a credential's secret in claude.ai, the credential receives a new ID. The old ID then answers `404` even though nothing was deleted.

To recover, the script lists the Bundle's credentials and searches for an entry whose name and hosts match the one it tracked. If it finds a match, it stores that entry's ID in place of the old one.